Hiding the use of an AI model in a vulnerability report loses more credibility than admitting it, Anthropic argues, since maintainers will discover it regardless. The remedy is a statement in the report's very first line whenever a model discovered the bug or wrote the draft. Anthropic gives this advice, labelled "Disclose AI involvement upfront," in its article "Preparing your security program for AI-accelerated offense."